A coding task sometimes depends on information that lives outside the project, such as documentation or the most recent API reference. You do not have to find that material yourself when working with Claude Code. Searching the web is one of the things this agentic coding tool from Anthropic can do, and it can use that ability when it needs such references.